**How do I set up my own role with specific features?**

*First week as admin on our Claude Enterprise plan. I want a role just for engineers. Where do I start?*

You need to be an Owner, a Primary Owner, or hold a custom role with Identity & Access set to "Can manage." Then:

1. Go to Organization settings > Roles and click "Add role."
2. Enter a name, such as "Developer," "Standard Access," or "Restricted."
3. Select the groups to assign to the role.
4. Toggle capabilities individually, or choose "All capabilities" or "All generally available."
5. Configure permissions, connectors, and models.
6. Click "Save role."

Custom roles only affect members whose role is set to "Custom," so your engineers need that setting and membership in an assigned group.